**Causes of Zoom Meeting SDK Web error 4012**

Error 4012, "Anonymous join not allowed", has two causes in the error-code reference of the Zoom plugin from Anthropic's knowledge-work-plugins repository. The app may be joining a meeting outside its own account without authorization, or it may have supplied neither an OBF token nor a ZAK token. The remedy depends on who joins and where. A bot should use an App Privilege Token, which is the OBF token. A human user should be joined with their own ZAK token. A meeting that belongs to the same account requires no token at all.